# Decision Guide: Should the Roadmap Change?

The roadmap-update skill in Anthropic's product-management plugin uses the phrase "roadmap whiplash" for the problem of changing a roadmap too readily. The questions below arrange its advice for the moment when new information arrives.

**Is this a roadmap change at all?** The skill separates two things. A "roadmap change" is a strategic reprioritization. A "scope adjustment" is normal execution refinement. Decide which of the two you are facing before going further.

**Does it match a common trigger?** Six are listed in the skill: a competitive move that requires a response, a dependency slip from another team, a technical discovery that changes estimates, customer feedback or research that changes priorities, a new strategic priority from leadership, and a resource change such as the team growing or shrinking or a key person leaving.

**Does it clear your threshold?** The advice is not to change the roadmap for every piece of new information. A team should have a threshold for change, and information that falls below it leaves the roadmap as it is.

**Is it truly urgent?** If it is not, hold the change and batch it with other updates at a natural cadence. The skill gives monthly and quarterly as examples. True urgency is the exception it allows for acting outside that rhythm.

**How often has this happened lately?** The skill recommends tracking how often the roadmap changes. Frequent changes may be a sign of unclear strategy, and the skill cautions against reading them as good responsiveness.